Seeing `evaluatedPermission === 'ask'` on a tool-use event does not prove that the agent uses `always_ask`. In Claude Managed Agents (beta namespace of the PHP SDK), a call also pauses with `ask` when the policy in force could not determine an outcome, which is how `auto` behaves in that case. Client code for `auto` agents keeps its approval branch for this reason, and it must never reply `allow` to every paused call.